Nothing happens on the embroidery shop's design workstation, although Claude's replies are full of actions. The developer declared one toolset, so the handler waits for a call whose `name` is `computer`, and it never finds one.

The computer use toolset, `computer_toolset_20260801`, contains 17 member tools. Each call on the Messages API is a `tool_use` block in which `name` is the member and a separate field, `toolset_name`, holds `computer`:

```json
{
  "type": "tool_use",
  "id": "toolu_01WkoTUvSHDzTBu2xnGk8Ep8",
  "name": "left_click",
  "toolset_name": "computer",
  "input": { "coordinate": [512, 742] }
}
```

The handler should dispatch on `name` together with `toolset_name`. For this block, the pair `computer` and `left_click` selects the shop's click routine, and `input` supplies the coordinate to click. The `id` is needed afterward, because the result is matched to the call by `tool_use_id`.